**Q: Support contacts toggle is on, Claude Enterprise. Who gets a human and who doesn't?**

With support contacts turned on, members of the groups your organization has designated can reach Anthropic's human support team. Everyone else in the organization gets AI support, which handles most questions instantly. One option widens the first set: checking Always include Admins and Owners extends human support to all Admins and Owners as well. So an employee who holds neither role and belongs to no designated group is routed to AI support. Primary Owners and Owners choose the groups in organization settings, and this routing was scheduled to take effect for all Enterprise plan organizations on June 8, 2026.